Only the label actually applied to a document is named in it. That detail shapes the GUID list that an AI security server uses to block Microsoft Purview sensitivity labels in the beta file checks of Inference hooks, available to Claude Enterprise organizations. If the list names a label but omits its sublabels, a file carrying one of those sublabels produces no `label_id` match. Each sublabel therefore belongs on the list. For the way to list labels, see Microsoft's "Create and configure sensitivity labels and their policies" guide.